Developers have nothing to configure to get Anthropic's multi-agent reviews on their new pull requests, because the reviews start automatically once the feature is enabled. The setup falls to an admin, who turns the feature on in Claude Code settings, installs the GitHub App and picks the repositories to be reviewed. That is the getting-started process for Code Review.